Bootstrap and Tailwind are CSS frameworks whose responsive class systems abstract away media query logic. As Anthropic's article "Build responsive web layouts" (October 10, 2025) explains, a developer adds classes such as `col-md-6` or `lg:flex-row`, and the styles are applied automatically at breakpoints (viewport widths) that the framework has predefined. The article shows a card grid marked up this way:

```html
<div class="grid grid-cols-1 lg:grid-cols-3 gap-4">
  <div class="card">...</div>
  <div class="card">...</div>
  <div class="card">...</div>
</div>
```